**The Oxylabs Web API plugin is marked "Verified" in the Claude marketplace. That's about Anthropic confirming who the developer is, correct?**

Correct. "Verified" is the developer tier shown on the Oxylabs Web API listing, and the marketplace explains it this way: "Verified plugins come from developers whose identity Anthropic has verified." The developer in this case is Oxylabs, which makes the plugin for live web search, page reading and company lookup. As defined there, the label concerns the identity of the developer behind the plugin, and Anthropic is the party that did the verifying.